**What results should I expect from Anthropic's "Communicating clearly" block on Claude Fable 5.2? My managers also want every report to list the files changed.**

That block is suggested system prompt text asking Claude Fable 5.2 for self-contained, plainly worded reports written for a low-context reader. When Anthropic tested it on agentic tasks, final reports came out less dense and contained fewer semicolons. On workflow automation tasks, sentences also got shorter.

For your managers' request, extend the prompt. Depending on the use case, you can add instructions about report length or ask the model to include particular details, such as the changed files. The block tells the model to leave out unnecessary details, so spell out the ones your readers need.